Leila supports a point-of-sale product used by a chain of bakeries, and the reporting feature is down. She has written out what happened, the impact, the status and the expected fix time, but the message stops abruptly there. What belongs after the facts?

The outage template of the `/draft-response` skill, from the customer-support plugin in Anthropic's knowledge-work-plugins repository, continues past those four labeled fields (What happened, Impact, Status, ETA for resolution). If a workaround applies, it adds, "In the meantime, you can [workaround]." The sender then commits personally: "I'm personally tracking this and will update you as soon as we have a resolution." The customer is pointed to the status page URL for real-time updates. The message ends with an apology for the disruption and, if it is known, a statement of what is being done to prevent recurrence.